**Q: How do I keep tool calls inside my network on a Claude Code self-hosted environment?**

Run the tools yourself as local MCP servers on the runner image, the image your self-hosted runners start from. The claude.ai connectors, such as GitHub, Slack, and Linear, can't meet that requirement, because Anthropic calls them from its own infrastructure and their traffic goes through `api.anthropic.com`. Install an equivalent local MCP server for each tool you need and use it instead of the connector. To also keep the connector itself out of self-hosted sessions, filter it with the `allowedMcpServers` and `deniedMcpServers` policy settings. Self-hosted environments are in public beta on Team and Enterprise plans.